**Q: Was DXC's case for Claude only about accuracy, or did its people care about how the model behaves?**

Behavior mattered as much as capability, according to Anthropic's case study on DXC Technology. Bill Pieroni, DXC's Global AI, Strategy & Growth Executive, said "Claude reasons in language a client can read, defend, and audit." He also judged that Claude does a better job of flagging uncertainty and asking rather than guessing, adding: "That type of behavior is what regulated work like insurance demands." On safety, Pieroni said that Anthropic "engineers safety into the model versus bolting it on as some kind of afterthought." These statements are Pieroni's assessment from DXC's evaluation of models.